A developer may want Claude to run code in a sandbox without taking on the work of managing that sandbox. The Claude API covers this with a container that Anthropic hosts, and file and bash sub-tools are already built into it. Nothing is executed on the client. This server-side tool is called code execution. It differs from the client-side bash tool, whose commands the developer's own application has to execute.